A wedding photographer spent the summer letting Claude work inside a client-scheduling app. The season is over, she has stopped using the app, and she is thinking of changing her password to cut Claude off.

The direct route is to revoke the permissions she granted. She linked the app through a custom connector, which connects Claude to a remote MCP (Model Context Protocol) server. During the OAuth sign-in she granted specific permissions, and Claude acted on her behalf without ever seeing her actual password. Those permissions can be revoked at any time, in either of two places. She can disconnect the connector in Claude's settings, or she can withdraw the access from the security settings of the third-party service, which here is the scheduling app.